Beyond company-specific news, a morning note drafted for an analyst also draws on the broader market picture: how futures moved overnight and what is happening pre-market, how sector exchange-traded funds (ETFs) performed, any relevant moves in commodities or currencies, and which key economic data come out today. The morning-note skill in anthropics/financial-services, published by Anthropic, groups these checks for Claude under the heading Market Context.